`[image content not shown]` is what a Claude Compliance API local session transcript displays where an image was sent. Local sessions run on users' machines, and their transcripts are available to Claude Enterprise organizations. The text follows the general form `[<block type> content not shown]`, which also covers PDFs and other binary or structured blocks. Each such block is replaced by a `text` block whose `truncated` field is `true`:

```json
{"type": "text", "text": "[image content not shown]", "truncated": true}
```